**I'm writing input validation for a form that sets `max_list_cost.amount` on Claude Managed Agents budgets. What are the format rules, and why is it a string?**

Accept only a whole number of cents written as a string, greater than zero, with no leading zeros. The value is in minor units of the currency, so `"50"` is fifty cents, `"500"` is $5 and `"2500"` is $25.00. Reject decimal forms such as `"25.00"`, since the API rejects them too; `"0"` and `"0500"` also break the rules. If your users type dollars, convert to cents before sending.

The field is a string rather than a number so that no float rounding is ever applied to the cap.